**Which shell Claude Code uses on Windows**

Enabling the preview PowerShell tool makes PowerShell the primary shell for Claude in Claude Code. POSIX scripts can still run through the Bash tool on machines that have Git Bash. As for the PowerShell version, Claude Code on Windows looks for version 7+ automatically and drops back to 5.1 otherwise. The first corresponds to `pwsh.exe` and the second to `powershell.exe`.